**Q: Can I just tell Claude for Manufacturing "pick the cheapest" up front and skip the comparison? And do suppliers who never reply count as declined?**

No on both counts. The plugin's `approval-gates.md` file treats phrases like "go ahead," "use your judgement" or "pick the cheapest," said before the supplier comparison was shown, as generic continuation. That kind of instruction is not a selection in the `supplier-quote-request` skill. Silence is not a selection either. The file says an event is never closed, and no supplier is treated as having declined, because a supplier went quiet.